Runbook authors at a solar-installation company have three AWS columns to fill in under the question, "Can our permit-filing agent's work be turned down here?" Someone has typed the same answer into all three.

The question is about classifier refusals, which occur when a safety check declines a request, and specifically about Managed Agents. Among the three AWS routes to Claude, Claude Platform on AWS alone lists classifier refusals in Managed Agents, and the status there is beta. Amazon Bedrock and Amazon Bedrock (bedrock-runtime) list them for the Messages API only. The same is true of Claude Models on Google Cloud and Microsoft Foundry. The Claude API also lists Managed Agents, in beta.

So the Managed Agents row gets "beta" under Claude Platform on AWS and "not listed" under both Bedrock columns. The Messages API row reads Available in all three, where a refusal shows as `stop_reason` set to `refusal`.